An identity profile, as defined in the `config-guide` skill of the `claude-tag-troubleshoot` plugin, is a named, reusable bundle of policy for @Claude. @Claude is the agent that responds when someone tags `@Claude` in a connected chat surface, and it is backed by remote Claude Code sessions. The plugin is published in the GitHub repository `anthropics/claude-tag-plugins`. According to the skill, profiles exist so that a single policy bundle can be defined one time and then reused across many places.